**Q: Claude Code refused to send credentials to a non-https endpoint. Since it involves a URL, should I be troubleshooting my network?**

Treat it as an authentication problem. Claude Code classifies this message as an authentication error, along with several other messages about OAuth and sign-in:

- `Refusing to send credentials to non-https token endpoint`
- `Issuer mismatch in authorization response (RFC 9207)`
- `Stopped an OAuth request`
- `This server's URL is missing or not a valid URL, so sign-in can't start`

Two of these mention an endpoint or a URL, which can make them look like connection failures. All four belong to the authentication group of the Claude Code error reference, so search there for the exact text you were shown.